Two breweries and a distillery share an owner, and each has its own Claude organization linked under one parent. A developer at the first brewery tries to count add-ons for all three with the key from the local publishing pipeline, but only the brewery's own can be read.

That is by design in the Plugins API for Claude Enterprise. Keys with `read:plugins` or `write:plugins` read and write only the organization where they were created. Reading across linked organizations takes a `read:org_audit` or `read:compliance_org_data` key created for all linked organizations, and each target organization must itself have access to the API.

With such a key, the developer passes each sibling's ID in the `organization_id` query parameter of `GET /v1/organizations/plugins`. The `read:compliance_org_data` scope grants these reads only while the Compliance API is on.